**Keeping personal approval over emails Claude sends**

To review every Gmail message before Claude sends, replies to, or forwards it, a user should choose Manual. The alternative lets those email actions run with no prompt, except when the organization requires approval or an automated check marks an action as risky, and the check does not catch every risky action. That alternative is Claude's Auto mode.